**I'd love to show the tool's name the moment my agent starts using it. Where do I find it in the Claude Agent SDK stream?**

It's in the `content_block_start` event, which you receive with partial messages enabled. That event has a `content_block`, and when its `type` is `"tool_use"`, a tool call is starting and the `name` field holds the tool name. The type check matters because text blocks also open with `content_block_start`. In these snippets, `event` is the `event` field of a stream event message.

```python
if event.get("type") == "content_block_start":
    content_block = event.get("content_block", {})
    if content_block.get("type") == "tool_use":
        print(content_block.get("name"))
```

```typescript
if (event.type === "content_block_start") {
  if (event.content_block.type === "tool_use") {
    console.log(event.content_block.name);
  }
}
```